Most of Kwame's day as a systems administrator is spent in a terminal. When a coworker asks whether an agent ever received a particular vendor's message, he wants to search the agent's mail and send a reply by typing commands, without writing an application.

For this the AgentMail plugin in the Claude marketplace includes `agentmail-cli`, the component that operates AgentMail from a shell with the official CLI (command-line interface). Its listing says to use it when the user wants commands for listing or creating inboxes, reading or searching mail, sending or replying, or managing drafts. Kwame's task touches three of these: he can list the inboxes to find the right one, search its mail for the vendor's message, and reply. AgentMail itself is the plugin that gives an agent its own email address, separate from the user's mailbox.